**`Administrator policy requires a Cloud gateway sign-in on this machine`**

Claude Code exits at startup with this message, on a machine where policy requires a Claude apps gateway sign-in, when another credential is present. Clear each one that applies:

- `ANTHROPIC_API_KEY` or `ANTHROPIC_AUTH_TOKEN` in the environment: unset the variable.
- An `apiKeyHelper` in settings: remove the entry.
- An API key saved from an earlier Claude Console login: run `claude auth logout`.

Afterward, a session that selects a cloud provider with `CLAUDE_CODE_USE_*` starts with no sign-in. In any other case, start `claude` and sign in with `/login`.